**Q: One of my connectors has an MCP App that saves data. If I delete the conversation in Claude Desktop on third-party (3P), does that data go with it?**

Only some of it, and only in newer versions. Data that a connector's MCP App saves can be in the `IndexedDB/` and `Local Storage/` folders of the application-data directory, for example `~/Library/Application Support/Claude-3p/` on macOS.

In Claude Desktop 20.10192.0 or later, when the app deletes a conversation, it also deletes the data that an MCP App saved for that conversation alone. Data that an MCP App shares between conversations can stay on the device after the conversation is gone.